The engineering director at a fintech firm wants every backend developer to have the team's code review plugin, while sales staff shouldn't be offered it at all. Until now she has sent reminder messages asking people to install or ignore it.

Admins on a Claude Enterprise plan can handle this with groups, which control plugin access in chat, Cowork, and Claude Code. Every plugin in the organization's marketplace can have group-level overrides, meaning a setting that applies to members of one specific group. The four choices are "Available to install," "Installed by default," "Required," and "Not available."

For the review plugin, an admin sets the override to "Required" for the backend group and "Not available" for the sales group. The QA group, where the plugin is useful but optional, could get "Available to install."